**We already have a plugin live in the Claude directory. If I push a new version and it fails, does the live one get pulled?**

It stays as it is. A newer version that doesn't pass leaves the published version of your plugin bundle unaffected.

In the Claude directory developer portal (claude.ai/directory/manage), **Published** means a version of the plugin is live in the directory. The card under that status also reports what's happening with any newer version, such as being scanned, waiting with a reviewer, or not passing. You can follow the update from the same card. While the status is **Published**, nobody needs to act unless the card names a newer version that needs changes.